**Finding blocked sign-in or sign-up attempts in the compliance feed**

An external anti-abuse service can reach a consequential decision about someone trying to sign in or sign up, and the Claude Compliance API logs the report of it. What was applied to the session shows up in `decision`, where `"blocked"` and `"unspecified"` are the two listed values. For correlation, the record may include the service's opaque session identifier in `abuse_session_id`, though that field is optional and nullable. To retrieve only these records, filter the activities endpoint by the type `abuse_decision_received`:

```
GET /v1/compliance/activities?activity_types[]=abuse_decision_received
```